`type` and `name` have fixed values on the wait tool, which Claude calls under async tools on the Claude Messages API when it has nothing else to do or say until a slow tool's result arrives. The smallest entry in `tools` is:

```json
{ "type": "wait_20261101", "name": "wait" }
```

Two optional properties can join them: `max_wait_seconds`, the longest that one wait can last, and `cache_control`. Any other optional tool property returns a 400 error. Claude Opus 4.8 and newer models accept the entry with no beta header for async tools, while an older model returns a 400 error.